**A batch action's execution rule**

A batch action is an assistant turn holding several member calls of Claude's browser use tool (`browser_toolset_20260801`). The response has the same shape as parallel tool use, but your application runs the blocks in order instead of concurrently and stops at the first failure. An example sequence is `left_click` on `ref_3`, then `type` with `{"text": "install"}`, then `key`, whose block looks like this:

```json
{
  "type": "tool_use",
  "id": "toolu_01FkP8rTz6uYh2mNq4LsXw7v",
  "name": "key",
  "toolset_name": "browser",
  "input": { "text": "Enter" }
}
```